**scVI configuration for small datasets**

scVI is configured as a simpler, more regularized model for datasets of fewer than 10k cells in the scRNA-seq integration reference of the scvi-tools skill (Anthropic's bio-research plugin). The suggested constructor arguments are `n_latent=10` for a smaller latent space, `n_layers=1` for a simpler model, and `dropout_rate=0.2` for more regularization. Training then uses `max_epochs=400` and `batch_size=64`.

```python
model = scvi.model.SCVI(
    adata,
    n_latent=10,         # Smaller latent space
    n_layers=1,          # Simpler model
    dropout_rate=0.2     # More regularization
)

model.train(
    max_epochs=400,
    batch_size=64
)
```